# Welcome Note for a New MCP Tunnel Operator

You are taking over an MCP tunnel on Claude Platform, so here is the background for your first week.

First, the feature's status. MCP tunnels on Claude Platform are in research preview, and access is requested at https://claude.com/form/mcp-tunnels. If you search for procedures, check which product they describe. Claude Enterprise has its own steps for tracking expiry dates, for responding to a compromised tunnel and for removing a tunnel, separate from the ones we follow.

Second, what you inherit from the design. Connectivity is outbound-only, traffic is encrypted end to end, and IP addresses are validated. Those are strong defaults, yet the overall security of the tunnel stack (the components we run, including the proxy and cloudflared) still depends on our configuration and on how we operate it. Two recurring duties fall to you.

**Credential rotation.** Two items rotate: the server certificate and the tunnel token. Keep both on a regular schedule. If you ever suspect a compromise, do not wait for the next scheduled date, because the guidance in that case is to rotate immediately.

**Log monitoring.** Make sure alerts exist for warnings, for errors and for unusual traffic patterns coming from the tunnel stack. Learn where the proxy logs, the cloudflared logs and the MCP server logs are kept. After a suspected breach, you will need to inspect all three for the window of suspected compromise, and that inspection has to be finished before a new tunnel is brought online.